Anthropic's monthly financial review is a Google Doc with a tab for each month, structured as a variance analysis against forecast, meaning a comparison of results with what was forecast. To write up a month, Alice Fong drops the relevant table from the financial model into the doc, links the supporting context, and asks Claude Cowork for a first pass in the team's established voice: "revenue was A versus B, off by C%, driven by D." She edits from there. Fong says referencing the prior month's document keeps the voice consistent.